**Can I save a request by bundling the result with the user's question on Haiku?**

*We run Claude Haiku 5.5 with async tools on the Messages API. A finished job and a new user message are both queued, and one request would be tidier than two.*

Use two requests on this model. A late result is the `tool_result` you send after first answering a slow call with `status: "running"`. Claude Haiku 5.5 disregards a late result more often when the user's text is in the same message.

The order is:

1. Send the ready result in a request of its own.
2. Wait for Claude's response.
3. Send the user's text.

The general rule for async tools is different: a ready result goes ahead of the user's text in one message. Treat Claude Haiku 5.5 as its own branch in your loop.